**Missing file diffs in self-hosted runner transcripts**

A transcript from a Claude Code self-hosted runner may show a Bash command with no file diff. That gap traces to version 2.1.330 (November 20, 2026), in which Bash commands on the runner began leaving the diff out whenever nothing required it. An administrator who wants all diffs back makes the change in managed settings, where the key is `bashEditDiffEnabled` and the value is true:

```json
"bashEditDiffEnabled": true
```